Nikolai Kamau joined a company on a Team plan and was told he has a capped amount of usage credits. He has not spent any yet and wants to confirm in Claude Code that the cap is there.

The `/usage` command answers this from version 2.1.236. That release made `/usage` show the usage-credits spend row for members of Team and Enterprise plans. It also shows a capped row at 0% before anything has been spent, so the row appears even when spending is still zero.

Nikolai types `/usage` in a session on Claude Code 2.1.236 or later. As a Team member with a cap and no spending so far, he sees the usage-credits row sitting at 0%.